An explicit cache breakpoint is set by attaching `cache_control` to a particular content block in a Claude Messages API request, as on this system text block:

```json
{
  "type": "text",
  "text": "You are a helpful assistant.",
  "cache_control": { "type": "ephemeral" }
}
```

It gives more control than automatic caching, where one top-level field lets the system choose the position. Use it when sections of a prompt change at different frequencies, or when you need to decide precisely what gets cached.